**Q: Odd one. My Claude Agent SDK result message has `subtype` of `success`, there's a value in `structured_output`, but `is_error` is `true`. The data looks plausible. Can I keep it?**

Don't use it. When `is_error` on a Claude Agent SDK result message is `true`, any `structured_output` value on that result should be ignored, and a `success` subtype doesn't change this. The `success` value only reports that the run ended without an error subtype. The `is_error` flag is set in cases such as the final model request ending in an API error or in a refusal. Handle that result as a failed run. In TypeScript the guard looks like this, where `msg` is the result message:

```typescript
if (msg.subtype === "success" && !msg.is_error && msg.structured_output) {
  console.log(msg.structured_output);
}
```